`client.beta.messages.stream` is the Python SDK call for thinking titles, the beta status lines that the Claude Messages API sends while Claude thinks. This example uses Claude Opus 5.6 with adaptive thinking, passes the beta in `betas`, and prints titles from `"thinking"` events and the answer from `"text"` events.

```python
import anthropic

client = anthropic.Anthropic()

with client.beta.messages.stream(
    model="claude-opus-5-6",
    max_tokens=16000,
    betas=["thinking-display-titles-2026-12-01"],
    thinking={"type": "adaptive", "display": "titles"},
    messages=[{"role": "user", "content": "Plan a phased rollout of a new search index."}],
) as stream:
    for event in stream:
        match event.type:
            case "thinking":
                print(event.thinking, end="", flush=True)
            case "text":
                print(event.text, end="", flush=True)
```